**In my Claude tool loop I strip each assistant response down to the `tool_use` block before sending the result. The thinking is just for display anyway, right?**

Don't strip it. With interleaved thinking, where Claude reasons between tool calls, each response has to go back whole when you return the next tool result, and that includes its thinking blocks. In the Messages API, this means the assistant message placed ahead of your `tool_result` should contain everything Claude returned in that response, not only the `tool_use` block.

Prompt caching gives you a further reason to leave the blocks alone. Interleaving places more thinking blocks between tool results, so dropping or clearing one of them invalidates more of the cache.